A large refactor may not fit in one context window. Claude 4.6 and later models and Claude Haiku 4.5 can take on such work incrementally, making progress on a handful of things, saving where matters stand, and continuing once a new context window begins. Orientation is maintained over the extended session because the model doesn't try everything at once. This capability, which especially emerges over multiple windows or iterations, is known as state tracking in long-horizon reasoning.